`ReviewExpiryDays` (`review_expiry_days` in Terraform) controls the days until Safety Case files and your team's responses expire in a customer-owned Amazon S3 bucket for Enterprise Frontier Safeguards (EFS), a beta feature. A changed value isn't limited to new files. It also covers the files that the bucket already holds, so lowering the number can expire older files and remove earlier versions.